**I installed the self-hosted Agent Proxy as a service and never saw a license. Where did it go?**

Check the log. Claude Code prints the license and beta notices when it downloads the proxy, and when the proxy runs as a service that output goes to the log. After the first download, you can also read `LICENSE.txt` and `THIRD_PARTY_NOTICES.txt`, which sit next to the downloaded proxy in this folder:

```
claude-agent-proxy/versions/<version>/
```

The folder is under the `$XDG_DATA_HOME` of the account that runs the proxy. That location is `~/.local/share` by default, so look in the proxy account's home directory, which may not be your own.